**Q: Enterprise admin here. How do I get a key for the Claude Enterprise Analytics API?**

A Primary Owner has to do the setup, so if that isn't your role, ask whoever holds it. The steps on the Enterprise plan are:

1. Open **Organization settings > API** at claude.ai/admin-settings/api-access.
2. Switch on the **Analytics API** toggle.
3. Create a key with the `read:analytics` scope.

With that key, the Claude Enterprise Analytics API returns per-user engagement, usage, and cost reports for your organization across Claude surfaces, including Claude Code. This API exists on Enterprise only; Teams plan organizations can't use it.